PR Steward, the Claude feature that pushes fixes to pull requests, can also handle pull requests opened by another service's bot, such as dependency updates from `renovate[bot]` or `dependabot[bot]`. When a check fails on one, PR Steward can start by itself and attempt a fix. Two conditions apply: the repository has to be on github.com, and it has to list the bot in `.claude/skills/steward/SKILL.md`. Add branch rules, then turn on PR Steward and add the repository, all before you list a bot.